An analyst has to present a model comparison to her finance lead after running the airline benchmark from Anthropic's "Picking the Right Model" workshop. She asks which numbers get collected and which chart files to look for.

The answer is in `references/tau2-bench.md`, the companion file for Sierra's tau2-bench in the `eval-audit-and-sweep` skill for Claude Code. It tells Claude how to read four measurements from `results.json`: pass rate, `agent_cost`, output tokens and generation time. It also tells Claude how to emit three plots:

```
sweep_tokens.png
sweep_cost.png
sweep_latency.png
```

These are the comparison plots of the sweep, the phase that runs the eval across models, thinking and effort settings. Because the file holds these instructions, the analyst does not need to explain the results format or the plot names in her prompt.